**Q: Just cloned claude-quickstarts. Which files matter in browser-use-demo?**

The README of the browser-use-demo, a Playwright-based browser automation demo for Claude, names four key items:

- `browser_use_demo/tools/browser.py` is the main tool and holds all of the browser actions.
- `browser_use_demo/loop.py` is the sampling loop, which makes the API calls and handles the responses.
- `browser_use_demo/streamlit.py` is the chat UI.
- `browser_use_demo/browser_tool_utils/` is a folder of JavaScript utilities for DOM extraction, element finding and form manipulation.

For what the browser can do, read `browser.py`. For how requests and responses are handled, read `loop.py`. The JavaScript that extracts the DOM, finds elements and manipulates forms is in `browser_tool_utils/`.